# Troubleshooting: Claude Seems Confused by a Long Multi-Option Prompt

**Symptom**

An application asks Claude to choose among many options in a single request. The prompt started out short, was then expanded with detailed criteria for each option, and Claude now appears confused or distracted.

**Cause**

Both versions of the prompt have a weakness. The short one demanded a lot of analysis while offering no proper guidance on how to do it. The long one supplies the guidance but has become enormous, which can confuse Claude because it must keep multiple complex analyses going simultaneously. With the advantages and drawbacks of every option in play at once, the model might get distracted.

**Fix**

Restructure the single request as a parallelization workflow: several specialized requests that run at the same time, followed by a final request that combines what they return.

1. Divide the long prompt so that each piece holds the criteria for just one option or aspect.
2. Send the same input, such as an image, to Claude once per piece, pairing it with that piece's specialized prompt. Run these requests in parallel.
3. Pass the collected results to a last Claude request that compares them and makes the recommendation.

**What changes**

Claude's attention is focused. Each request presents one specific analysis, so the model no longer has to juggle several complex considerations in the same response.

Further tuning also becomes easier. The prompt for each sub-task can be improved and tested independently. If an app that picks a material for a part gives weak ceramic evaluations, the developer can work on the ceramic prompt alone and leave the metal and polymer prompts as they are.